**Handling a 400 when listing environments**

An HTTP 400 from the Claude API's beta List Environments call, `GET /v1/environments`, can't be told apart by status alone, because two method-specific errors share that status and the general HTTP errors that apply to every method remain possible too. Read the response body and check this path:

```
error.details.error_code
```

For this endpoint, the specific values that can be found there are `organization_on_hold` and `claude_code_key_creator_not_member`.